**`append()` and `load()` in `PostgresSessionStore`**

`append()` and `load()` are the write and read methods of the `SessionStore` transcript protocol in the Claude Agent SDK for Python. The reference Postgres adapter, `PostgresSessionStore`, implements `append()` as a single multi-row `INSERT ... SELECT unnest($entries::jsonb[])`. Its `load()` is `SELECT entry ... ORDER BY seq`, where `seq` is the `bigserial` column that orders entries. Because entries are `jsonb`, object keys come back reordered; the contract allows this, but entries should not be byte-compared.